**Can a plugin hook call a file straight out of the plugin's `node_modules` folder if I'm listing in the Claude plugin directory?**

No. A command in a hook, skill, or script that names a file inside the plugin's `node_modules` gets the finding **Installs code in a way the directory can’t check**. When your organization has Verified status, the scan refuses a new plugin with it, or an update that adds it.

Two fixes work. One is to run the package through `npx` at the version recorded in `package-lock.json`:

```bash
npx -y <package>@1.2.3
```

The other is to copy the file into the plugin. Committing `node_modules` isn't a way around this, since validation blocks that folder beside `package-lock.json`.